When developer tools like Claude Code run on Microsoft Foundry, an organization may want an identity for each user, caps set in dollars, and attribution to teams. According to Anthropic's listing for a webinar on Claude in Microsoft Foundry scheduled for November 12, 2026, these three capabilities can be added alongside the Azure controls the organization already has. The product that adds them is the Claude apps Gateway.